The Design plugin is optional for a design system drift review in Claude Cowork, the workflow in which Claude checks shipped screens and open pull requests against a team's design system. The plugin offers `/design-system`, a command structured to audit components for naming, token use and hardcoded values. If an admin manages plugins and Design is not available yet, the user skips the plugin step, because the review prompt works without it.